MCP proxy servers that use static client IDs carry a consent requirement in Model Context Protocol (MCP) authorization, version 2026-07-28. Such a server MUST obtain user consent for each dynamically registered client, and it has to do so before forwarding to a third-party authorization server. That third-party server may require additional consent of its own. The rule counters confused deputy attacks, in which stolen authorization codes yield access tokens without user consent.